**Q: We've already settled internally how we handle things like director notice for written consents. Will the corporate-legal `/written-consent` skill respect that, and how will I see what it checked?**

If your house position is recorded in `~/.claude/plugins/config/claude-for-legal/corporate-legal/CLAUDE.md`, the skill tells Claude to apply it and to note the legal backstop being relied on. This covers the state-law consent questions the skill researches, such as unanimity, notice and valid signature forms. To show its work, the skill, part of Anthropic's claude-for-legal repository, has Claude add a short "State-law notice" block to the output. That block summarizes what Claude confirmed or flagged, so you aren't left wondering.